**Q: My code treats every Claude API reply as either text or a tool call, never both. A colleague says that's wrong. Who's right?**

Your colleague is right. A single assistant message from the Claude API can contain multiple blocks, so explanatory text and a tool request can arrive together. In the Python reminder example from the Claude Academy course "Building with the Claude API", assistant messages pair a TextBlock with a ToolUseBlock. The TextBlock holds Claude's explanatory text, and the ToolUseBlock requests a tool call, such as `add_duration_to_datetime` to calculate a date or `set_reminder` to set the reminder. Code that assumes one kind of content per message can miss part of such a reply, so look at every block the message contains.